A file such as `.claude/hookify.warn-rm.local.md` is what appears after a user asks to be warned about rm -rf by typing `/hookify Warn me when I use rm -rf commands`. The path shows the convention: the directory is `.claude/`, the filename begins with `hookify.`, a short name comes next, and `.local.md` closes it. Every rule file of hookify, the plugin in Anthropic's claude-plugins-official repository, is stored and named as `.claude/hookify.<name>.local.md`.